**Pull request: prepare the eval runner for hill-climbing**

This change readies our runner for `/claude-api hillclimb`, which alters the Claude-powered app once per round and re-runs the same eval. Round N writes to `vN/`.

*Always run the complete set.* The option to skip cases that passed last time is removed. Every round now runs every case at the chosen rep count, which keeps all scores in the history directly comparable. Per-case rows go to `vN/results.jsonl` and the aggregate goes to `vN/summary.json`.

*Write a trace for each case.* Transcripts are saved as `vN/traces/<id>_rep<k>.json` for train and test cases alike, because the report and the before/after pairs need them. A reviewer may ask whether this leaks held-out data. The wall between train and test is enforced at hand-off: the Analyze step, which proposes the next change, passes along only the train files.

*Raise concurrency.* The loop can turn over only as fast as each pass finishes, so concurrency now goes up to the rate limit. That setting is conditional on retries backing off with jitter, which this change also adds.

*Stop swallowing config errors.* The old code caught any failure, retried it and finally scored the case zero. When a round changes a config setting such as `effort`, that behavior is the expensive failure: the config error is disguised as retries or zeros and the whole set runs anyway. A validation error now surfaces loudly, so one probe case is enough to reveal a rejected setting cheaply.